**How to request returns sensitivity tables with the private-equity plugin**

This guide covers `/returns`, a slash command in the private-equity vertical plugin of Anthropic's anthropics/financial-services repository on GitHub. The command's file, `commands/returns.md`, describes its job as "Build IRR/MOIC sensitivity tables". IRR is the internal rate of return and MOIC is the multiple on invested capital; a sensitivity table shows how such figures move as assumptions change.

1. **Decide what to pass in.** The argument hint reads `[company or deal parameters]`, so the command can be followed by a company or by the terms of a deal.

2. **Supply deal parameters if you have them.** When they are provided, the command instructs Claude to use them.

3. **Prepare for questions if you do not.** Without deal parameters, Claude is instructed to ask you for entry EBITDA (earnings before interest, taxes, depreciation and amortization at entry), the valuation and the financing assumptions.

4. **Know what gets varied.** The command has Claude load a skill named `returns-analysis` and model private equity returns. Sensitivity runs across the entry multiple, the leverage, the exit multiple and growth scenarios.

5. **Have the result reviewed.** According to the repository's README, the agents do not make investment recommendations or execute transactions, and every output is staged for human sign-off. The README also says that nothing in the repository is investment, legal, tax or accounting advice, and that you are responsible for verifying outputs and for compliance with the laws and regulations that apply to your firm.